**Retention period for data from programmatic tool calling? Same as code execution or different?**

The same containers are involved, and the period is up to 30 days. Programmatic tool calling, where Claude calls your tools from code, is built on the code execution infrastructure and uses its sandbox containers. Container data, which includes execution artifacts and outputs, is kept for as long as 30 days. A summary file that Claude's script writes while aggregating sales figures counts as container data, for example. The feature is not eligible for zero data retention and is not HIPAA eligible. These terms apply to `/v1/messages` requests that use the `code_execution` tool, which must be version `code_execution_20260120` or later for programmatic tool calling.